**"Timeouts / Retries / Duplicate Events" in the Zoom plugin's webhook guide**

"Timeouts / Retries / Duplicate Events" is an entry in the Common Issues troubleshooting guide of the Zoom plugin for Claude, in the anthropics/knowledge-work-plugins repository. Its symptom is that Zoom retries webhook delivery and the integration processes the same event multiple times. One fix it gives is to respond fast: acknowledge the request as soon as possible, then enqueue the work, placing it in a queue to be handled after the response has gone out.